**I like to know what I'm in for before starting a setup wizard. What order does the `regulatory-legal` cold-start interview go in?**

There are four steps in the `cold-start-interview` skill of the `regulatory-legal` plugin, from anthropics/claude-for-legal. First, Claude is told to check whether a configuration already exists. Second comes the interview itself, which opens with Part 0, covering your role and your integrations, and then moves on to which regulators to watch, where your policies live and what you count as material. Third, the skill has Claude connect your policy folder and index the policies in it. Last, it writes your watchlist and materiality threshold to the plugin's configuration file.